**`client.user_profiles.retrieve` during EFS onboarding**

`client.user_profiles.retrieve(profile_id)` in the Anthropic Python SDK fetches a user profile, which identifies an end customer to Anthropic. A platform offering Enterprise Frontier Safeguards (EFS) on Amazon Bedrock calls it after creating the profile to learn whether Anthropic has approved it. Onboarding must not continue until `programs.efs.status` reads `active`. The C# and Go SDKs spell that field `Programs.Efs.Status`.

```python
import anthropic

client = anthropic.Anthropic()

profile_id = "uprof_011CZkZCu8hGbp5mYRQgUmz9"
profile = client.user_profiles.retrieve(profile_id)

print(profile.programs)
```